**My request code already targets the Claude API. Will the same request shape work on Google Cloud? I assumed the model name always moves into the URL there.**

That assumption holds for only one of the two offerings. Claude Models on Google Cloud (Anthropic managed) serves Claude API endpoints of the form `/v1/{endpoint}` and keeps the Claude API's request format: `model` stays in the request body, and the version travels in an `anthropic-version` header.

Claude Models on Google Cloud (Google managed) is the one you have in mind. It goes through Agent Platform prediction endpoints, takes `model` in the URL, and expects `anthropic_version` as a field of the request body. Watch the spelling: the header on the Anthropic managed offering has a hyphen, while the body field on the Google managed offering has an underscore.